Dmitri is writing a small test script that sends hand-built requests to a Model Context Protocol (MCP) server. He wants to know the least he must include alongside each request's params and what he can leave for later.

The answer is in `RequestMetaObject`, the type of a request's `_meta` (metadata) field in the MCP 2026-07-28 schema. It extends the general `MetaObject` type with five keys. Two are required: `"io.modelcontextprotocol/protocolVersion"` and `"io.modelcontextprotocol/clientCapabilities"`.

```json
{
  "_meta": {
    "io.modelcontextprotocol/protocolVersion": "2026-07-28",
    "io.modelcontextprotocol/clientCapabilities": {}
  }
}
```

Three are optional. `progressToken` asks for progress notifications. `"io.modelcontextprotocol/clientInfo"` identifies the client software, and clients SHOULD send it on every request unless specifically configured not to. `"io.modelcontextprotocol/logLevel"` sets the desired log level and is deprecated as of 2026-07-28. Dmitri starts with the required pair and then adds `clientInfo`.